The admin who signs agreements for a bakery-supply ordering bot is away for three weeks. Meanwhile, a backend developer has a branch ready that tags each Claude request with the wholesale client it belongs to, and she is holding the merge until the paperwork is done.

She can merge now. The tag is a user profile ID, and a company may create user profiles and send their IDs without accepting the terms for offering zero data retention (ZDR) to end customers. That holds whether the terms come later or never.

The terms gate the offer of ZDR itself. Before promising it to a client, the company must accept them and check which end customers are eligible. Having a user profile doesn't make a client eligible, and on the models that the terms cover, ZDR goes only to eligible business customers.